If starting a thread fails, starting another one is no remedy, so Python code that sends `thread={"type": "create"}` itself tolerates far less there than on a continue request. This covers both uses of the create request in message threads (beta `message-threads-2026-08-12`, Claude Messages API): the opening turn and a replay of the full conversation. Almost every `anthropic.APIStatusError` goes straight back to the caller. One code at `error.details.error_code` is the exception; it makes the code set its `threaded` flag to `False` and send the same turn again with no `thread` field. That code is `thread_unsupported_request`.